**Q: I launched Claude Code inside my app's folder, but the bug involves a shared library in a different directory. Do I have to quit and restart from somewhere else?**

A restart isn't needed. Use the `/add-dir` command, which grants Claude file access to an additional directory. Add the shared library's directory that way, and Claude can work with those files as well as the ones in your app's folder.

The grant applies to the current session. In Claude Code a session is one run of `claude` in a directory, from launch to exit, so the extra access that `/add-dir` gives is scoped to the run in which you used the command.